A cleanup script that deletes unused credentials or domain entries from a Claude Tag Bundle, or drops repositories and plugins from its lists, may not be reversible. Putting an item back counts as adding it, and some Claude organizations can't add any of those four things through the Claude Tag API (beta, Claude Enterprise organizations only). Claude Tag calls these organizations with restricted changes, and they should treat each removal as possibly permanent.